Knowing when Zoom's AI content is ready is handled with webhooks in the partner-built Zoom plugin for Claude. When a meeting finishes, `meeting.ended` fires and a summary will follow soon; finished recording processing, possibly with a summary, triggers `recording.completed`; a ready transcript triggers `recording.transcript_completed`. The sample handler unpacks the request like this:

```javascript
const { event, payload } = req.body;
```

It identifies the meeting through `payload.object.uuid` and replies with status 200. The handler appears in the plugin's AI Companion Integration guide.